After each weekly planning call, a studio operations lead copies Zoom's automatic recap into the project tracker by hand. Her developer wants to fetch it with code instead.

The Zoom plugin's AI Companion Integration guide, in Anthropic's `knowledge-work-plugins` repository, gives the endpoint for a Zoom AI Companion meeting summary: `GET /v2/meetings/{meetingUUID}/meeting_summary`. The request goes to `https://api.zoom.us` with a bearer access token, where `encodedUUID` is the URL-encoded meeting UUID:

```javascript
const response = await fetch(
  `https://api.zoom.us/v2/meetings/${encodedUUID}/meeting_summary`,
  {
    headers: { 'Authorization': `Bearer ${accessToken}` }
  }
);
```

Three prerequisites must hold first. The Meeting Summary feature has to be enabled in account settings. The developer needs a Server-to-Server OAuth app with admin scopes. And the meeting must have ended with a summary generated, so a call still in progress does not qualify.